**Q: My Claude Code setup has piled up a lot of skills over time. Is there a way to see which ones I'm not actually using?**

Yes. Run the `/skill-doctor` command in Claude Code:

```
/skill-doctor
```

It lists which of your loaded skills go unused, and it shows what each one costs in context, meaning the room that the skill takes up in the conversation. With both pieces of information in front of you, you can prune the skills that you don't need. A skill that is loaded, goes unused and still costs context is the kind that `/skill-doctor` helps you spot.